**Q: Moved my Claude Science project into Claude. In the old chats Claude isn't saving anything new to project memory. Broken?**

That's expected. In chats brought over from the standalone Claude Science app, Claude can read the project's memory but can't add to it. New chats in the same project are where Claude uses project memory, so start one there.

A fresh chat in the project also solves two related problems: memory being switched off in a moved chat, and needing to work with a moved file larger than 30 MB. If your organization has HIPAA compliance enabled, project memory doesn't come over from the app in the first place.